Two colleagues compare configurations that look up their bucket records at Anthropic. Noor's identifier starts with a short prefix, while Ben's, used through Claude Platform on AWS, looks like an Amazon resource name. They ask which one is wrong.

Both are valid. The `anthropic_beta_external_storage` data source in the Anthropic Terraform provider (public beta) has one required argument, `external_storage_id` (String), the External Storage ID, which starts with `estrg_`:

```hcl
data "anthropic_beta_external_storage" "logs" {
  external_storage_id = "estrg_..."
}
```

Through Claude Platform on AWS, storage whose `provider_config.type` is `aws` has its bucket ARN as its ID instead: `arn:<partition>:s3:::<bucket_name>`, where `<partition>` is the partition of the bucket's region. That is Ben's case. The data source's read-only `id` attribute follows the same format, so it holds an `estrg_` ID for Noor and the ARN for Ben.